Enterprise Data Controls (`anthropic-edc`) and Enterprise Frontier Safeguards (`anthropic-efs`) can both reach an AWS account by inheritance if its AWS Organization enrolls. An EFS platform on Amazon Bedrock, a company serving Claude to its own customers, prevents that by opting the account out of each. Doing so could end the account's zero data retention too.

```bash
aws bedrock put-trusted-access-program-account-enrollment \
  --program-identifier anthropic-efs \
  --opt-in disabled \
  --region us-east-1

aws bedrock put-trusted-access-program-account-enrollment \
  --program-identifier anthropic-edc \
  --opt-in disabled \
  --region us-east-1
```